Presien tested Claude against real worksite data with a single multi-part prompt. It asked Claude to identify recent high-risk trenching detection events, create a toolbox talk for site crews, save a draft email to site leads, and block the next morning in the calendar to review before sending. Anthropic's case study, which does not name the model version, reports that Claude executed the full sequence while reasoning across video, events, telemetry and policy documents.